**`claude --debug` for hooks that don't fire**

`claude --debug` starts a Claude Code session in which you can watch hook evaluation live. It is the next step when `/hooks`, the list of active hook configurations, shows your hook but the hook still doesn't fire:

```bash
claude --debug
```

After the session starts, trigger the tool call that should fire the hook. An outdated listing is a different problem. If `/hooks` still shows the old definition a few seconds after you save, run `/hooks` again to refresh the view.